**Q: Should I fetch past events first and then subscribe, or subscribe first? I'm on the Python SDK for Claude Managed Agents with async tools and don't want gaps or doubles.**

Subscribe first. A stream delivers only events that are new from the moment it opens, so anything earlier, including what happened while you were disconnected, has to come from the history list. Anthropic's example client opens the stream and reads the history inside it, keeping events that have `processed_at`:

```python
with client.beta.sessions.events.stream(session.id) as stream:
    history = [e for e in client.beta.sessions.events.list(session.id) if e.processed_at]
    for event in itertools.chain(history, stream):
        if event.id in seen:
            continue
        seen.add(event.id)
        ...
```

Doubles are handled by `seen`, a set of event IDs. An event that shows up in both history and stream, or again after a reconnect, is processed once.